**Claude Platform on AWS is still AWS, so Claude Sonnet 5 needs the `anthropic.` prefix there, correct?**

Incorrect: the prefix goes with Amazon Bedrock, not with AWS in general. On Claude Platform on AWS you use the plain ID. The three forms of the Claude Sonnet 5 model ID are:

```
Amazon Bedrock                     anthropic.claude-sonnet-5
Amazon Bedrock (bedrock-runtime)   global.anthropic.claude-sonnet-5
All other platforms                claude-sonnet-5
```

"All other platforms" covers the Claude API, Claude Platform on AWS, Microsoft Foundry, and Claude Models on Google Cloud in both its Google managed and Anthropic managed versions. The two Bedrock IDs also differ from each other, since only bedrock-runtime adds `global.` at the front.